Section 14 of the GNU General Public License v3.0 (GPLv3) is titled "Revised Versions of this License". It says the Free Software Foundation may publish revised or new versions of the license from time to time, and that each version receives a distinguishing version number. Such versions will be similar in spirit to the present one but may differ in detail to address new problems or concerns. Anthropic's anthropics/skills repository reproduces this text in THIRD_PARTY_NOTICES.md.